A software vendor's review dashboard shows employees' claude.ai conversations. Reviewers complain that a reply mentions a drafted requirements document, but the dashboard displays no sign of that document.

Structured documents that Claude generates inside a chat are called artifacts. The Compliance API's Get chat messages endpoint (Claude Enterprise organizations, `read:compliance_user_data` scope) lists them per message in the `artifacts` array. It holds versioned documents, for example code or Markdown, that the assistant generated or updated in that response.

```json
"artifacts": [
  {
    "id": "claude_artifact_01HqRsTuVwXyZa2BcDeFgH4J",
    "version_id": "claude_artifact_version_01KmNpQrSt3UvWxYz5AbCdEfG",
    "title": "Dashboard Requirements Draft",
    "artifact_type": "text/markdown"
  }
]
```

The dashboard can show `title` as the label and use `artifact_type` to decide how to render the document. The entry above carries no document text; fetch that by passing `version_id` to the artifact content endpoint. `artifacts` can be `null`.